**No workspace has touched our S3 bucket yet. Isn't that the safe window to change its key?**

*It's activated for Enterprise Frontier Safeguards customer-owned storage (beta, Claude Admin API) but not attached anywhere, so I figured nothing could break.*

The attach would break. Anthropic checks an activated, still unused Amazon S3 bucket again when you attach it to a workspace, and it refuses the attach if the default encryption key changed after activation. What you do next depends on the IAM roles. If they have fixed names, such as `anthropic-efs-ingest`, don't register that bucket a second time; create a new bucket with the setup file. For roles you created with your own tooling, there is a key-switch procedure that begins with deleting the External Storage and ends with registering and activating again.